**Appearance of the control for signing in to a connector with Claude**

Developers styling a login page for a remote MCP connector with a Verified listing don't need to design the look of the Claude sign-in control themselves. Under the beta sign-in option, two ready-made appearances exist, one dark and one light, and the developer picks between them. In both, the Claude logo comes first and the phrase follows it. These are the two versions of the Claude button shown by the connector's authorization server.